`/usage-credits`, the Claude Code command for managing usage credits, has a minimum version in three kinds of organization: self-serve Enterprise organizations, Enterprise trials, and Enterprise organizations billed through AWS Marketplace. There it requires Claude Code v2.1.248 or later. An earlier version rejects the command with this message:

```text
Unknown command: /usage-credits
```